**Proxy or gateway rejections of review requests**

A proxy or gateway in the path of a Claude Code self-hosted session may reject model requests that ask for auto mode's server-side review. Such a rejection can fail the turn without any warning in the runner's log. If the turn failed before the test command ran and the log has no `auto mode server check` line, check for these rejections, and have the proxy or gateway pass the review request and results through. Self-hosted environments are in public beta on Team and Enterprise plans; the test needs v2.1.341 or later on runner and session.